**`has_more` and `next_page` as stop conditions**

`has_more` becomes `false` at the same point that `next_page` becomes `null`, and that point is the end of the list on `GET /v1/compliance/organizations/{org_uuid}/user_preferences`. This is the Claude Compliance API endpoint for members' saved instructions, in beta and restricted to Claude Enterprise organizations. The length of the `data` array says nothing about whether the list is finished. A page may carry fewer records than `limit` asked for, or zero records, while later pages remain to be fetched.